**Q: Suppose something the MCP infrastructure folks run breaks, or nobody needs it anymore. What's supposed to be written down about it?**

For resources that it manages, the Model Context Protocol (MCP) Infrastructure Working Group has a success criterion with three parts. Each resource has a named owner, recorded configuration, and instructions for maintenance, recovery, and removal. A breakage is covered by the recovery instructions, and a resource that is no longer needed by the removal instructions.

The criterion applies to resources managed by the Infrastructure Working Group; other working groups and interest groups keep responsibility for their own work and services. Configuration and changes should be recorded so that they can be reviewed and reproduced.